HTTP 201 is the status that signals success after your back end pushes authorization values to `https://auth.claude.com/v1/oauth/par` in the Sign in with Claude beta. You then have 600 seconds in which the returned reference is valid, a limit that the body reports as `expires_in`. The reference itself arrives in the `request_uri` field, as in this sample body:

```json
{"request_uri": "urn:ietf:params:oauth:request_uri:EXAMPLE", "expires_in": 600}
```